**The example `data-scientist` subagent for Claude Code**

`data-scientist` is Anthropic's example of a domain-specific Claude Code subagent, built for data analysis work: SQL queries, BigQuery operations, and data insights. Its frontmatter grants three tools and names a model:

```yaml
---
name: data-scientist
description: Data analysis expert for SQL queries, BigQuery operations, and data insights. Use proactively for data analysis tasks and queries.
tools: Bash, Read, Write
model: sonnet
---
```

The `model: sonnet` line is set explicitly for more capable analysis.